**Q: KeyError on `server_tool_use` when I read `usage` from the first event of a Claude web search stream. Wrong field name?**

The name is right, but the event is wrong. The search count for a streamed Messages API response is reported in `message_delta`, near the end of the stream, at `usage.server_tool_use.web_search_requests`. In Anthropic's Claude Opus 5.6 example, the `usage` object in the opening `message_start` event has no `server_tool_use` field, which matches your error. The later event looks like this:

```json
{"type":"message_delta","delta":{"stop_reason":"end_turn","stop_sequence":null},"usage":{"input_tokens":10682,"cache_creation_input_tokens":0,"cache_read_input_tokens":0,"output_tokens":510,"server_tool_use":{"web_search_requests":1}}}
```

Here `web_search_requests` is 1, meaning one search was made during the response. Move your lookup into the `message_delta` handler.